**My understanding is that Claude can actually write follow-ups into Wispr Flow, and isn't limited to reading them. Have I got that right? And what about my notes?**

You have it right for action items. Through the Wispr Flow integration, Claude can create action items, update them and search them, which the marketplace listing presents as the way to keep follow-ups from slipping. For scratchpad notes, the listing describes searching and referencing: Claude can find your Wispr Flow scratchpad notes and draw on them alongside your meeting history. One conversation could therefore cover checking a note, comparing it with a past meeting and adding a follow-up task.